# Review notes: a draft rollout plan for Claude's Microsoft 365 connector

An administrator at a company on a Claude Enterprise plan submitted this plan, and a colleague commented on each line.

> 1. Revoke `Mail.Read` so that Outlook search stops working.

**Comment:** The search may keep running. More than one Microsoft permission can cover the same tool, and Outlook search can continue through `Mail.ReadWrite` once `Mail.Read` is revoked.

> 2. If we change our minds, select **Grant admin consent** to restore only `Mail.Read`.

**Comment:** That action isn't selective. **Grant admin consent** in Microsoft Entra and the admin consent links both approve every permission the connector requests. Add a follow-up step to revoke again whatever should stay out.

> 3. Announce the connector and wait for reports.

**Comment:** Test before announcing. Connect a work or school account, open a new conversation in Claude, select **+**, and turn on **Microsoft 365**, listed under **Connectors** or **Plugins**. Ask for a document you know exists in SharePoint and compare Claude's answer with SharePoint itself.

> 4. A successful search proves that setup is complete.

**Comment:** It doesn't exercise write tools, which let Claude change content. If they are on, send this request and then look in Outlook for the draft:

```
Draft an email to myself, but don't send it.
```

Should either request fail, Team and Enterprise plans let you check from Claude which Microsoft permissions the tenant (your organization in Microsoft Entra) has approved.